The model version is one of the fixed terms in a Priority Tier commitment on the Claude API. A commitment does not span the whole Claude lineup: it names one specific version, for example Claude Sonnet 4.6, alongside its input and output tokens per minute and its duration. Several models support the legacy service tiers feature, but support alone does not mean that an organization's commitment covers them. New commitments are no longer available for purchase.